**Q: I'm reading the math call sequence in `k12-lesson-differentiation`. It looks like several lookups can go out at the same time once the standard is found. Am I reading that correctly?**

You are. Once the standard resolves, Anthropic's `k12-lesson-differentiation` skill tells Claude to issue four Learning Commons Knowledge Graph calls as one parallel batch, each with its full parameters:

```
find_standards_progression_from_standard(caseIdentifierUUID, direction="backward")
find_standards_progression_from_standard(caseIdentifierUUID, direction="forward")
find_misconceptions_for_standard(caseIdentifierUUID, subject="Mathematics")
find_learning_components_from_standard(caseIdentifierUUID)
```

They can run together because each depends only on the `caseIdentifierUUID`, the identifier extracted from the resolved standard. The Illustrative Mathematics lesson-materials lookup stays outside the batch. It has its own lookup modes and its own teacher confirmation, so it runs separately.